`globalThis.console` is the log destination of the Anthropic TypeScript SDK (`@anthropic-ai/sdk`) when no custom logger is provided. This default logger prints headers and bodies, which some other loggers, such as pino, leave out. It has a limit on Node.js and Bun, though: these runtimes shorten nested values, so the `messages` field of a request is displayed as `[Array]` in place of its contents.